**Where best-practice questions about Stripe payment flows lead**

The CheckoutSessions API, which Stripe recommends, and modern payment methods are the basis of the guidance that a developer receives after asking Claude about Stripe best practices while implementing a payment flow. That claim comes from the usage instructions in a claude.com marketplace listing, and it applies when Claude is working with the Stripe plugin.